The raw request and response bodies of a Messages API tool loop are the JSON exchanged with the Claude API while Claude calls a tool and receives its result. They are worth reading in two situations: when you call the API directly with no SDK, and when you need to debug what your code actually sends.